An agency producer already has a good still of a creator holding a client's shoe. He worries that once the still becomes a 12-second clip, the shoe will slowly change shape.

The QuickDesign skill in the anthropics/claude-plugins-community repository addresses this for UGC (user-generated-content style) product ads made with Seedance 2.0 R2V, its reference-to-video option. It tells Claude to pass both kinds of image. The nano-banana-2 edit, where subject and product are already composited, goes first as `@Image1` and anchors action, pose and setting. The raw product photos follow as `@Image2` and `@Image3`. The skill calls these pixel anchors: they keep the product from drifting or hallucinating during 12 seconds of motion.

```bash
--reference-image /path/to/banana-edit.png \
--reference-image /path/to/product-side.jpg \
--reference-image /path/to/product-top.jpg \
```

The prompt then ties them together, as in "The held shoe matches @Image2 / @Image3 exactly."